**Q: When an asset-comps map calls a rival "ahead of" our drug, I read that as being about the development timeline only. Have I understood it?**

You have. In the asset-comps synthesis phase from anthropics/life-sciences, "ahead of" or "behind" the subject asset (the drug the competitive map is built around) refers to development timing, not to efficacy or safety. A rival marked as ahead is further along on stage and stated milestones, and the label makes no claim about how well it works. For efficacy and safety, a separate requirement applies: every such figure has to be given with its trial, population, line of therapy and comparator.